Kwame is reviewing code in one of the cloud-platform packages of the Anthropic SDK for TypeScript. The code takes the model name out of the request and places it in the address being called, and it adds version and beta fields to the body. He is about to flag it for altering what the caller sent.

The CLAUDE.md file of `anthropic-sdk-typescript` classifies this kind of change directly. Protocol translation for a platform is mapping, not rewriting the request. The file names the cases: `model` goes into the URL, and `anthropic_version` and `anthropic_beta` go into the body.

The rule is one the Claude SDKs share, and it applies to the platform clients, which in this repository live in `packages/{aws,bedrock,foundry,google-cloud,vertex}-sdk`. Since the code Kwame is reading performs these translations, he treats it as mapping and withdraws the comment.